A utilization review nurse at a commercial insurer has used software that stops with a cryptic message and no way forward. Before trying a new review tool, she asks what happens when a request goes wrong.

In the anthropics/healthcare repository, the Prior Authorization Review Skill gives Claude four practices to follow: provide clear, actionable error messages, give users options when things go wrong, validate data quality at each step, and execute MCP calls in parallel where possible. MCP calls are its queries to connectors for provider, diagnosis code and coverage data, and the skill runs them in parallel for performance.

The skill's error handling shows the first three practices at work. If confidence in clinical data extraction falls below 60%, Claude is instructed to warn the nurse with the confidence score and the low-confidence areas, then offer to continue, request additional documentation, or abort.